A procurement analyst at a US publishing company is filling in an internal inventory of software and writes that Claude "runs in the US," reasoning that the company and all its staff are based there. Her colleague asks whether anyone has checked.

The answer depends on a Claude Enterprise setting named US-only inference, available on usage-based Enterprise plans. Inference is the model processing that happens when Claude generates a response. While the setting is off, the organization's inference may be routed to servers in other regions, for speed and availability. Only when the setting is on does all inference run on servers located in the United States. The analyst should look at the toggle's current state, or ask someone who can see it, before recording the processing location.